Two things define a Smart Report's sharing: the set of organization members who can open this aggregate usage analysis by link, and their permission to open the rendering in which findings are attributed to individual members. An organization admin can alter these, as can the report's own delegate (the member who ran it under a limited reporting scope). Such edits show up in `GET /v1/compliance/activities` on the Claude API under the type `claude_insights_report_sharing_updated`.